Two events make risk detection in self-hosted Claude Managed Agents send email: it paused an agent, or its daily review of sessions turned up new high-risk ones. Silencing these messages entirely requires taking the whole `mail` section out of the settings, because a recipient list with no entries prevents server startup. If you alone want to stop receiving them, ask an administrator to apply a change that drops your address from `mail.recipients`.